In Claude Managed Agents (beta `managed-agents-2026-04-01`), `allowed_hosts` lists the specific hosts that a cloud environment with `"type": "limited"` networking may reach. The array sits inside the `networking` object, next to `allow_package_managers` and `allow_mcp_servers`. This is a complete body for `POST /v1/environments`:

```json
{
  "name": "restricted-env",
  "config": {
    "type": "cloud",
    "networking": {
      "type": "limited",
      "allow_package_managers": true,
      "allow_mcp_servers": true,
      "allowed_hosts": ["api.example.com"]
    }
  }
}
```